While reviewing a colleague's script, Fatima, a network engineer at a logistics firm, sees two rules for Claude in Slack that name only a host. One permits it and one forbids it, and she wonders what each covers when nothing else is specified.

These rules are domain entries in a Claude Tag bundle, created through the Claude Tag API, which is in beta for Claude Enterprise organizations. The defaults in the `match` object depend on the action:

| Field | Allow | Block |
| :- | :- | :- |
| `methods` | `GET`, `HEAD`, `OPTIONS` | Every method |
| `ports` | `443` | Every port |
| `path_patterns` | Every path | Every path |

So a host-only allow entry needs `methods` or `ports` set to cover `POST` or another port. A block entry is broad by default, yet Claude's fetch tool and plain HTTP requests follow the environment's network access instead of it.